A client's stock allocation has wandered from its target, two of her positions are underwater, and a note in the firm's client records says her income changed. Her advisor wonders whether an automated prep sheet would turn all this into instructions to trade.

In Anthropic's Claude for Financial Advisors plugin, the pre-meeting template for client review prep labels these items as topics instead. The rebalance item reports drift against the reference (such as the household's IPS or assigned model) per the portfolio platform, and is marked "for discussion". The tax-loss harvesting item lists positions with unrealized losses that the portfolio platform or custodian returned, also "for discussion". The Roth conversion item states what the data shows, for example an income change noted in the CRM, and is marked "worth modelling". Under the plugin's design, the recommendation itself stays with the advisor.